**Post-leak audit of our Claude Enterprise MCP tunnel turned up a token and a certificate that nobody can explain. What now?**

In this audit the Owner compares **Certificates** on the tunnel's page with the engineer's list of expected certificate authorities (CAs) and checks each token. An item is unknown when no cluster or host uses it and no Owner recognizes it.

Revoke unknown items unless the unrecorded-CA exception rules that out. The exception holds when a leftover-CA case applies (such as an unfinished replacement or a return to the old CA), a running proxy might still serve that CA, and you have no record of its fingerprint. Then the Owner revokes no certificate and contacts the Anthropic account team.

Whether or not you revoke, follow the response for a compromised MCP tunnel.